128,000 is the largest `max_tokens` value that Claude Sonnet 5.5 supports, and it is the value to set, with a streamed response, when the model runs as a coding agent. How much the agent thinks is a separate choice made through the effort level. A clearly specified job starts at `medium`, and one that is harder or longer gets `high`. Those two effort starting points cover agentic coding and multistep tool use alike.